MCP stands for Model Context Protocol, and the MCP connector is the Claude Platform feature that connects Claude to MCP servers. It is one of two paths for working with such servers. The other is to build an MCP client of one's own, a task covered by the Model Context Protocol project's guide at https://modelcontextprotocol.io/docs/develop/build-client.